**Q: My understanding is that in Microsoft Copilot Studio I can pick Claude for particular specialized tasks. True?**

That is correct. Copilot Studio, Microsoft's tool for creating and customizing enterprise-grade agents, has multiagent systems and prompt tools. Anthropic's September 24, 2025 announcement said that with those two features, agent builders can choose Claude for specialized tasks as they see fit. The Anthropic models offered in Copilot Studio at that launch were Claude Sonnet 4 and Claude Opus 4.1, and users reached them by opting in through Microsoft's Frontier Program.